Working in WSL, Hiroshi launches Claude Code with an extra folder that doesn't exist yet, expecting a later step to create it. Since updating, that step misbehaves. One command fails because the folder already exists, and another places its output inside the folder instead of creating it.

The extra folder came from the `--add-dir` flag, and Hiroshi has the Bash sandbox on. Claude Code 2.1.326 (November 16, 2026) changed the Bash sandbox on Linux and WSL to create some missing `--add-dir` folders before each sandboxed command. As a result, commands that create those folders can fail, skip, or land inside them.

Hiroshi should assume that a folder named in `--add-dir` may already be present when a sandboxed command starts, and adjust any step that expects to be the one creating it.